# Worked example: reading one federation issuer object

Suppose you call the Claude API's beta endpoint `GET /v1/organizations/federation_issuers` with an `org:admin` OAuth access token (Admin API keys are not accepted). The documented 200 response contains this element in its `data` array. Several values are placeholders that repeat the field name.

```json
{
  "id": "fdis_01SDCCSbTxrXDpWc1phhtcfK",
  "archived_at": "2019-12-27T18:11:19.117Z",
  "archived_by_actor_id": "archived_by_actor_id",
  "check_jti": true,
  "created_at": "2024-10-30T23:58:27.427722Z",
  "created_by_actor_id": "created_by_actor_id",
  "issuer_url": "https://token.actions.githubusercontent.com",
  "jwks": {
    "type": "discovery",
    "ca_cert_pem": "ca_cert_pem",
    "discovery_base": "discovery_base"
  },
  "jwks_polling_disabled_at": "2019-12-27T18:11:19.117Z",
  "max_jwt_lifetime_seconds": 0,
  "name": "github-actions",
  "poll_status": {
    "consecutive_failures": 0,
    "last_fetched_at": "2019-12-27T18:11:19.117Z",
    "next_poll_at": "2019-12-27T18:11:19.117Z"
  },
  "type": "federation_issuer",
  "updated_at": "2024-10-30T23:58:27.427722Z",
  "updated_by_actor_id": "updated_by_actor_id"
}
```

*What kind of object is it?* The `type` value `"federation_issuer"` answers that, and the `id` begins with `fdis_`.

*Which issuer is it?* The `name` reads `github-actions`, and `issuer_url` points to `https://token.actions.githubusercontent.com`.

*Which members are nested?* There are two. `jwks` has its own `type`, here `"discovery"`, accompanied by `ca_cert_pem` and `discovery_base`. `poll_status` groups `consecutive_failures`, `last_fetched_at` and `next_poll_at`. Code that wants the failure count of the first issuer therefore reads `data[0].poll_status.consecutive_failures`, which is 0 in this sample.

*What else sits at the top level?* `check_jti`, `max_jwt_lifetime_seconds` and `jwks_polling_disabled_at` are direct members of the issuer. Note that `jwks_polling_disabled_at` is outside both `jwks` and `poll_status`.

*Where is the change history?* Six audit fields form three pairs of a timestamp and an actor identifier: `created_at` with `created_by_actor_id`, `updated_at` with `updated_by_actor_id`, and `archived_at` with `archived_by_actor_id`.